**How do I find out when I can use Claude again after hitting my limit?**

*Usage credits are off. Ran out. When does it come back?*

The error message itself tells you. If you reach one of your Claude plan's usage limits and haven't enabled usage credits (the pay-as-you-go option on paid plans), Claude displays an error that includes the reset time. For the five-hour session limit, it reads "5-hour limit reached - resets [time]". For the weekly limit, it reads "You've reached your weekly limit. It resets [day] at [time]." The day and time filled into those brackets are when you can use Claude again.